An infrastructure engineer whose company runs on AWS has been asked to estimate how hard it would be to add an AI model to their product. Before guessing, she looks for a company on the same cloud that has described how the work went.

Tines, a workflow automation platform that runs on AWS, integrated Claude through Amazon Bedrock. In Anthropic's case study, Stephen O'Brien, who leads the Product team at Tines, reported on the experience: "Amazon Bedrock made integration straightforward from a technical, security, and infrastructure perspective." He added, "We love that it didn't expand our risk envelope." The case study says the integration validated Tines' choice of Claude. These remarks are O'Brien's description of Tines' own integration, covering the three angles he listed and the company's level of risk.